Sonnet and Haiku support for structured outputs comes to six models on Claude Platform. The four Sonnet IDs are `claude-sonnet-5-6`, `claude-sonnet-5-5`, `claude-sonnet-5` and `claude-sonnet-4-6`. The two Haiku IDs are `claude-haiku-5-5` and `claude-haiku-4-5-20251001`. On each of them, the feature makes Claude's response follow a JSON schema that the developer sends with the request. Structured outputs has stable status.